Halfway through a refactor of her data-cleaning scripts, Mei watches Claude Code read three files, run a test, edit a function and run the test again. Then it starts on a module she wanted left alone, and she wonders whether she must wait for it to finish before correcting it.

She is watching the agentic loop, the cycle Claude works through for every task in Claude Code: gather context, take action, verify results, and repeat until the task is done. Each tool use returns information that informs the next step, which is why a test result leads to an edit and then to another test run.

Mei doesn't have to wait. She can interrupt the agentic loop at any point and redirect Claude, for example by telling it to leave that module unchanged.